An IT support lead at a furniture retailer is writing a one-page guide for staff who keep forwarding her odd messages and asking whether they are safe. She wants to recommend a scam-checking add-on for Claude and needs the exact list of what it contains.

The Malwarebytes plugin for Claude provides six tools:

```
reputation-check_link
reputation-check_phone
reputation-check_email
reputation-whois
reputation-report
reputation-scan_all
```

All six names start with `reputation-`. The plugin as a whole verifies links, emails, phone numbers and domains against Malwarebytes threat intelligence directly from Claude. Its marketplace listing says it returns instant scam verdicts, domain ownership details and risk levels, and that users can report suspicious indicators back to Malwarebytes. Her guide can quote the six tool names exactly and direct staff to the "Add to Claude" button on the plugin's Claude marketplace page.